**The Bash tool's schema comes from Anthropic, so Anthropic runs the commands for me, right?**

No. On the Claude API, the Bash tool is a client tool: Anthropic defines its schema, but your code does the executing. A client tool is any tool that your code runs and that produces a `tool_use` block. That covers two kinds: tools that you define yourself, and Anthropic-schema client tools such as Bash.

Server tools, such as web search and web fetch, are the ones that Anthropic runs. They appear as `server_tool_use` blocks and need no `tool_result` from you, whereas each client `tool_use` block does need one.